"AI Fluency for small businesses," a course on Claude Academy, teaches learners to recognize what generative AI is capable of and where it is limited. Two limitations it names are hallucinations and knowledge cutoffs. The goal is for owners and staff to set realistic expectations for using AI in their business, supported by a working mental model of what today's AI can and can't do reliably.